**The Man Group talk at Code with Claude covers compliance approval too, correct? Not only the trading results?**

Correct. The description of Tushara Fernando's London session, "Building signals that trade themselves," tells viewers they will "walk away with the governance model that lets compliance say yes to AI on your most load-bearing workflows." That is the description's own claim about what the session offers: a governance model under which compliance can approve AI use on the workflows a firm depends on most. The setting is Man Group, a regulated investment firm, where a governed skills framework and a core data layer for Claude Code supported trading signals that AI researched, backtested and proposed. A recording of the session is offered on its claude.com page.